The `international-expansion` skill of Anthropic's employment-legal plugin (claude-for-legal repository) tells Claude to load its context from one configuration file:

```
~/.claude/plugins/config/claude-for-legal/employment-legal/CLAUDE.md
```

From it, Claude is to read the jurisdictional footprint, the escalation table and any existing expansion notes. Claude is also told to prepend to its output the work-product header found in the file's `## Outputs` section, a header that differs by user role.